**`always_ask` as the fallback default on Amazon Bedrock**

`always_ask` is a permission policy under which every tool call waits for your approval. In Claude Managed Agents on Amazon Bedrock (beta), the agent toolset and MCP toolsets default to it where the `auto` policy isn't available. Otherwise their default is `auto`, which has three possible outcomes for a call: running without your approval, waiting for it, or being denied. Either default applies only when you leave the policy unset in the toolset's `default_config` field (`defaultConfig` in Java and PHP, `DefaultConfig` in C# and Go).